# Briefing: the Code with Claude session "Getting more out of Claude Platform"

"Getting more out of Claude Platform" is a session on Anthropic's Code with Claude program. Its published description opens with three goals in one line: "Cut cost, manage context, boost intelligence." The session promises to show attendees how to put Anthropic's latest platform capabilities to work, and live demos are its stated method.

**What the session says it will cover**

1. *Prompt caching.* Attendees are told that they will see "what great prompt caching looks like" through a live demo.
2. *Lean context for long-running agents.* Three capabilities are grouped under this topic: tool search, programmatic tool calling and compaction. The session presents all three as ways to keep context lean when an agent runs for a long time.
3. *The advisor strategy.* Anthropic's description offers this as the route to "a cost-effective intelligence boost."

**How the pieces relate**

Five capabilities are named in total: prompt caching, tool search, programmatic tool calling, compaction and the advisor strategy. Three of the five share a single purpose, which is context management for long-running agents. The advisor strategy touches two of the headline goals at once, because it is described both as raising intelligence and as being cost-effective.